**Q: Who is Claude supposed to be writing for when it posts about an incident in Slack? The engineers who already know the system?**

A: The intended reader is someone with no background at all. claude-tag-oncall, the plugin of oncall skills for @Claude Tag in Slack in Anthropic's anthropics/claude-tag-plugins repository, sets the rule "Zero-context reader, always." Every post Claude makes, whether an interim update, a finding, a handoff or a write-up, is meant for a person who has never seen the service or the incident. Each post is supposed to say what the thing is, what users see, since when, and what is being done about it. The plugin asks for all of this in short plain sentences.